After an acquisition, a houseplant-care chat app has to move its API traffic into its new parent company's organization. The app sends only the newest messages each turn, using message threads, the Claude Messages API beta enabled by the `thread` field and the `message-threads-2026-08-12` header. One line on the migration checklist decides whether that design survives: the settings of the destination organization. Message threads don't support organizations that have Inference hooks enabled, and they don't support organizations that have HIPAA readiness enabled. Either setting alone rules threads out. The parent company turns out to use Inference hooks, so the app drops `thread` and sends ordinary `POST /v1/messages` requests that carry the full `messages`, `system` and `tools` from its own copy of each conversation. Pricing and rate limits are the same either way, because threads change neither.